**Are the Phone Plans endpoints in the Zoom Phone API both just GET calls? That's my impression from skimming.**

Your impression is accurate. The Phone Plans tag in the Zoom Phone API contains two operations, and each uses GET. `GET /phone/calling_plans` lists calling plans under the operation ID `listCallingPlans`, and `GET /phone/plans` lists plan information under `listPhonePlans`.

```
GET https://api.zoom.us/v2/phone/calling_plans
GET https://api.zoom.us/v2/phone/plans
```

This is how the tag appears in the Phone endpoint inventory of the Zoom plugin, a partner-built Claude plugin in Anthropic's knowledge-work-plugins repository. The inventory's methods and paths are generated from the official Zoom API Hub `paths` object.